`bash`, `write` and `edit` are three of the built-in tools in `agent_toolset_20260401`, the prebuilt toolset of Claude Managed Agents. The `bash` tool executes bash commands in a shell session. The `write` tool writes a file to the local filesystem. The `edit` tool performs string replacement in a file.